One-on-one meetings in Windmill can be created and checked from Claude, and the tool names for that area use hyphens: `one-on-ones_create`, `one-on-ones_calendar_query`, `one-on-one-events_next` and `one-on-one-events_query`. Separately, `help_center_search`, `help_center_page_load` and `load_resources` appear in the same tool list. All seven belong to the Windmill HR connector, published in the Claude marketplace.